A locksmith-training app wraps every Claude call in a hand-written loop: if the answer comes back declined, the loop resends the question to a second model. The developer wants the API to do that work instead.

Server-side fallback fits. It retries a refused request on another model inside the same Messages API call. The feature is in beta, so each request must carry a beta header. Beta headers give access to experimental features and new model capabilities before they become part of the standard API. Two values turn this one on: `server-side-fallback-2026-07-01` or `server-side-fallback-2026-06-01`. In the Python SDK, the value goes in `betas`:

```python
client = anthropic.Anthropic()

response = client.beta.messages.create(
    model="claude-opus-5-6",
    max_tokens=1024,
    fallbacks="default",
    messages=[{"role": "user", "content": "How does a pin tumbler lock work?"}],
    betas=["server-side-fallback-2026-07-01"],
)
```

With `fallbacks="default"`, a refusal category that has no recommended model stays refused.